**Pointing a verdict script at test evidence**

A result file that the proof pack, the verdict-computing script, cannot parse is no evidence, so each test suite and each canary (a run against intentionally broken code) must be recorded with a `junit` or `log` path. Entries identify their `module` by its folder under `modernized/$system/`, or may name a unit for an uplift. Anything a reader needs goes in `note`, cause first and below 250 characters. Alongside `suites` and `canaries` sit `date`, `leftOut` and `legacy` with its `ran`, `how` and `why`. This record of paths and words is `analysis/$system/equivalence/test-runs.json`, which Claude writes a single time in step 5 of the Code Modernization plugin's `modernize-verify`.